**A resent request repeats the tool's work**

Repeated execution is the risk when an MCP server sends `401` or `403` too late. Say an agent in a self-hosted Claude Managed Agents deployment calls a tool, the tool starts, and partway through something fails. Answering with one of those statuses leaves the deployment free to resend the request, which runs the tool twice. Those two statuses are meant for a missing or invalid token and for a missing scope. For any failure that comes after the tool's start, the MCP server's owner should have the server return a tool error.